"The honesty line" is a rule in the grant-rfp-writer skill of Anthropic's Small Business plugin. It tells Claude: "Never fabricate past performance, staff credentials, program outcomes, financials, or partnerships." The rule governs grant and RFP (request for proposals) responses. The skill's drafting reference explains that on a federal application the certification page states that the submission is true and complete, and that false statements carry consequences under the False Claims Act. One invented sentence is enough to create that legal exposure.